The numbers in a retailer's finance reconciliation tool look short. Cost code `CC-4410` shows $200 USD, yet the team lead insists she also labeled a separate chat with that code. The missing $50 USD appears in a line that has no code at all.

The tool is using a Usage and Cost Analytics API report by project tag. A project with `cost_code` set to `CC-4410` that costs $200 USD shows up as $200 USD there, and the rest is listed with no value. A report with chat and session tags, which are labels on work outside claude.ai projects, also counts the $50 USD chat carrying the same tag, so the total for `CC-4410` becomes $250 USD. The developer gets that total by grouping on `tags.claude_apps[cost_code]`. Such reports are in beta for eligible Claude Enterprise organizations.